Estimating a migration for a Python interior-design assistant, the developer budgets two weeks to rewrite every Claude call. The company is moving the app to AWS authentication and billing, and he expects new method names for messages and for the beta session calls.

The estimate can shrink. A client for Claude Platform on AWS, which Anthropic operates, is used exactly like the first-party `Anthropic()` client once it is constructed. Calls such as `client.messages.create(...)` and `client.beta.sessions.*` keep their form, and model IDs stay bare. After `pip install -U "anthropic[aws]"`, the construction line is what changes:

```python
from anthropic import AnthropicAWS

client = AnthropicAWS()
client.messages.create(
    model="claude-opus-5-6",
    max_tokens=1024,
    messages=[{"role": "user", "content": "Suggest a palette for a small kitchen."}],
)
```

He must also set `AWS_REGION` and `ANTHROPIC_AWS_WORKSPACE_ID`, which have no defaults, and check the app's features against the per-feature exceptions to parity.